**Q: We have two Linear accounts we'd like Claude Tag to use. If I add a second key, will it switch on across all of Slack like the first one did?**

It won't. A second credential for the same service is off everywhere until you choose where Claude may use it.

To add it, go to **Organization settings > Claude Tag**, select the **Claude's connectors** tab under **Claude's access**, and open the Linear connector's page. Open the **⋮** menu at the top of the page, not the one on a credential's row, and select **Add credential**. Then pick the workspaces or channels for the new credential under **Assign access** on the same page.

The on-everywhere behavior you saw applies to the first credential added for a service from the **Claude's connectors** tab.